Streaming a `compaction` block from the Claude Messages API yields three events: `content_block_start`, a single `content_block_delta`, and `content_block_stop`. The block contains the summary written by threshold compaction, the beta feature (`compact-2026-01-12`, edit `compact_20260112`) that condenses older context at a token threshold. Unlike a text block, it has no intermediate streaming, and its one delta carries the complete summary.